**A second role that was supposed to take something away**

Kwame administers Claude Enterprise for a publisher. Interns belong to the editorial group, whose role grants web search. To restrict them, he built an "Interns" role with web search off and assigned it as well. The interns still have web search.

Custom role permissions in Claude Enterprise are additive. If any role that a member holds through their groups grants a feature, the member has it, and one role can't remove a permission granted by another. To restrict the interns, Kwame has to make sure that none of their roles grants web search, for example by taking them out of the editorial group.

The same rule helps when someone needs more. For a person handling both billing and user management, he can create one role covering both areas, or add them to several groups whose roles cover those areas.